# Architecture decision record: name the streaming client explicitly

**Status:** accepted.

**Context.** Our writing assistant shows Claude's output while it is being generated. It uses the Anthropic PHP SDK, where `$client->messages->create(...)` returns one finished message with its blocks in `$message->content`, and `$client->messages->createStream(...)` returns a Server-Sent Events (SSE) stream. We need the second method:

```php
$stream = $client->messages->createStream(
    maxTokens: 1024,
    messages: [['role' => 'user', 'content' => 'Hello, Claude']],
    model: Model::CLAUDE_OPUS_5_6,
);

foreach ($stream as $event) {
    echo $event->type . PHP_EOL;
}
```

Incremental delivery depends on the PSR-18 HTTP client (PSR-18 is the PHP standard for such clients). It must return the response body piece by piece. If it buffers, this loop receives every event at once after the response completes.

**Options.**

1. Rely on discovery. If Guzzle is the PSR-18 client that the SDK discovers, the SDK sets it up for streaming automatically.
2. Supply a streaming-capable PSR-18 client through the `streamingTransporter` request option.

**Decision.** We take option 2, so that our own code states which client carries streams.

```php
use Anthropic\RequestOptions;
use GuzzleHttp\Client as GuzzleClient;

$client = new Client(
    requestOptions: RequestOptions::with(streamingTransporter: new GuzzleClient(['stream' => true])),
);
```

**Related limit.** A stream that has begun and then sends no data for 5 minutes fails by default. We keep that value for now. Should a feature need a shorter or longer allowance for silence, it sets the `streamIdleTimeout` request option, a number of seconds, on the client or on the individual request.

**Consequence.** Whoever replaces the transporter must confirm that the new client streams, by checking that events appear one after another.